**Where to host a Claude Desktop bootstrap server**

A bootstrap server, the HTTPS endpoint that returns each Claude Desktop user's configuration, should be hosted on the organization's private network rather than the public internet. A VPC, a corporate intranet, or a position behind a zero-trust access proxy all qualify. The response can carry inference credentials, so an unauthenticated or under-authorized endpoint leaks them to anyone who can reach the URL. Reachability from managed devices is sufficient.